A freelance translator runs her whole business from a Hotmail address she has had for years. She pastes client emails into Claude one by one, believing that a direct link needs a company IT department.

It doesn't. Claude's Microsoft 365 connector accepts personal Microsoft accounts, such as Outlook.com, Hotmail, Live or MSN accounts, on the Free, Pro, Max and Ultra plans. No admin has to set anything up. A personal account connects Outlook and OneDrive, and Claude can also draft and send emails, manage calendar events, and create and update files.

In Claude on the web, she finds Microsoft 365 in the list of connectors, clicks "Connect," chooses "Personal account" and signs in. Team and Enterprise plans aren't shown this option. SharePoint and Teams aren't part of a personal account, and only one Microsoft account can be connected at a time.